The `/sprint-planning` skill in Anthropic's product-management plugin (repository anthropics/knowledge-work-plugins) has a "supercharged" mode that applies only when the user connects tools. Each tool adds something specific. A project tracker lets the skill pull the backlog, create the sprint and assign items. A calendar lets it account for PTO (paid time off) and meetings when working out capacity. Chat lets it share the sprint plan with the team.